**Send file content** and **Check prompts and tool calls** both have to be off for an AI security server to judge uploads by Microsoft Purview sensitivity label without receiving text extracted from them. These are Claude Enterprise Inference hooks switches, and file checks are in beta. The first starts off and the second starts on. With the second off, the server no longer receives, or checks, members' prompts, tool calls, or text that an app puts in a message. Organizations on a HIPAA-ready Enterprise plan, and a few other organization types, can't use file settings or turn off **Check prompts and tool calls**.